Rewriting the system prompt or tool list has a cost on models with preserved thinking: the reasoning from earlier turns can't come along. On a Claude API message thread (beta), such a change needs a new create request with the full conversation, and the old reasoning blocks in it are no longer valid. Including them risks a 400 error reading "bound to a different conversation". Filter out both `thinking` and `redacted_thinking` blocks, and keep them out whenever the conversation is replayed afterward.